Drafts are one of the things that can interrupt Claude for Outlook. Opening a reply, a forward, or a new email can stop Claude, even if you pinned its pane earlier. If Claude is not open beside the draft, select the Claude button there, then pin the pane again with the pin icon at its top.